**The `Select with numbers` prompt in Claude Code**

`Select with numbers` is the prompt that follows a menu in Claude Code's opt-in screen reader mode, and it names the valid range of choices. Menus normally navigated with arrow keys, permission prompts included, are announced as numbered lines above it. Type an option's number and press Enter. A number outside the list makes Claude Code announce the valid range so you can retry. Escape cancels a menu whose prompt ends with `or Escape to cancel`. The `/effort` selector, otherwise a slider, uses this format too.